Mei-Ling, a platform engineer at a game studio, needs to point one region at a different storage bucket. The studio runs Claude on Google Cloud's Agent Platform with settings in several regions, and she worries that a request mentioning only one region will wipe the others.

It will not. The Claude API's beta endpoint Update Google-Managed Project Data Controls leaves alone whatever the request omits: controls and regions that are left out stay as they are.

```
POST /v1/organizations/providers/google/projects/{project_number}/data_controls
```

This endpoint turns a control on or off, or changes the key or bucket set for a region. Mei-Ling can therefore send only the region whose bucket is changing. The other regions keep their buckets, and the encryption key control, which she does not mention, keeps its current state.